**`storage_not_attachable`. The bucket exists in AWS and I can see it. What gives?**

Existing in AWS isn't enough for customer-owned storage under Enterprise Frontier Safeguards (EFS, in beta). This Admin API attach error usually has one of two causes. Either the bucket isn't activated, or `external_storage_id` doesn't name External Storage in your organization. External Storage is Anthropic's record of your bucket, not the bucket itself.

Check the ID first. If it is right, activate the bucket, shown here in Python:

```python
client = anthropic.Anthropic()

storage = client.beta.organization.external_storage.activate(
    "estrg_01SDCCSbTxrXDpWc1phhtcfK"
)

print(f"status: {storage.status.type}")
```

When every check passes, the status becomes `available` and the bucket is ready to attach. Send the attach request again after you activate the bucket or correct the ID. If the error's `message` gives some other reason, contact your Anthropic account team.